The digest skill in Anthropic's Enterprise Search plugin gives Claude separate gathering instructions for cloud storage and the project tracker. From cloud storage, Claude is to find documents recently modified or shared with the user and note new comments on docs the user owns or collaborates on. From the project tracker, it is to collect three things: tasks assigned to the user that are new or updated, tasks completed by others that the user follows, and comments on tasks the user is involved with.